The `content` field in the Claude Messages API takes different forms depending on direction. Within a request, a message's `content` can be either a string, as in `{"role": "user", "content": "Hello, Claude"}`, or an array of blocks. Within a response, `content` is an array of blocks, for example `[{"type": "text", "text": "Hello!"}]`.